Getting one output file per page of a PDF calls for a fresh writer on every pass through the loop, so that each writer holds exactly one page:

```python
from pypdf import PdfReader, PdfWriter

reader = PdfReader("input.pdf")
for i, page in enumerate(reader.pages):
    writer = PdfWriter()
    writer.add_page(page)
    with open(f"page_{i+1}.pdf", "wb") as output:
        writer.write(output)
```

The index `i` from `enumerate(reader.pages)` supplies the file name through `f"page_{i+1}.pdf"`. Anthropic's `pdf` skill, published in the anthropics/skills GitHub repository, gives this pypdf code as its way to split a PDF.